**Briefing: Vendr Software Pricing Tools in the Claude marketplace**

Vendr Software Pricing Tools is a plugin with its own page in the Claude marketplace on claude.com, at claude.com/marketplace/plugins/vendr-software-pricing-tools. The listing describes it in one line as "Model Context Protocol tools for Vendr software pricing insights." Model Context Protocol is commonly shortened to MCP, so the plugin can be summarized as a set of MCP tools whose subject is the pricing of software.

According to the listing, a user can get three kinds of information through the plugin. The first is price estimates, the second is company information, and the third is product catalog data.

The plugin's page also has a Tools heading, and three names appear under it, in this order:

```
searchCompaniesAndProducts
getCustomPriceEstimate
getNegotiationInsights
```

Each identifier is written as a single word in camel case, which means that it starts with a lowercase letter and capitalizes each later word. One name begins with the verb "search" and the other two begin with "get." The word "negotiation" appears in the third tool's name, although the listing's short description mentions only estimates, company information and catalog data.

The marketplace page carries an "Add to Claude" link, which opens in a new tab.